A flag on a deal that has gone quiet creates work for the business owner, whereas a drafted follow-up removes it. A useful draft builds on the last exchange, the promises made and anything left open: "You were going to check with Priya on the changeover timing — any word?" is a real message, while "Following up on our conversation" is generic and converts poorly. On this reasoning, the crm-autopilot skill in Anthropic's small-business plugin has Claude write the next touch, read the shared voice profile so it sounds like the owner, and hold it for approval.